**The Clerk plugin in the Claude marketplace**

Clerk has a listing in the Claude marketplace at claude.com/marketplace/plugins/clerk, under the tagline "Add authentication, organizations, and billing." The plugin lets a developer add Clerk authentication to an app directly through Claude, and the listing page carries an "Add to Claude" link. Authentication here means confirming who a user is when that user signs in to an application.

According to the listing, the plugin gives access to two kinds of material. The first is up-to-date snippets for the Clerk SDK. An SDK, or software development kit, is the library that an app uses to work with a service, and a snippet is a short piece of code that shows one use of it. The second is implementation patterns, meaning worked approaches to common tasks.

The listing names three authentication areas that these snippets and patterns cover:

- **Sign-in flows**, the steps a user goes through to log in.
- **Session management**, which keeps track of a signed-in user across requests.
- **Route protection**, which limits certain pages or endpoints of an app to users who are allowed to reach them.

Two tools appear on the Clerk listing, and both have SDK snippets in their names:

```
clerk_sdk_snippet
list_clerk_sdk_snippets
```

The first name uses the singular "snippet" and begins with `clerk_`, while the second uses the plural "snippets" and begins with `list_`.